A burst of requests that passes one of the Claude Managed Agents (beta) limits, such as 60 requests per minute on Environments, is answered with HTTP `429` and the error type `rate_limit_error`. Applications built on the Anthropic SDK get an automatic retry, because the SDK picks up the wait time from the response. A client that sends HTTP requests itself can find the same wait time, expressed in seconds, in the `retry-after` header.